**Picking a model for the Messages API on the Claude API. Would a smaller one like Claude Haiku 5.5 let me skip refusal handling?**

It wouldn't. Classifier refusals, responses with `stop_reason` set to `refusal` after a safety classifier declines a request, have the status Available in the Messages API on the Claude API for twelve models:

- Claude Fable 5.2, Claude Fable 5.1 and Claude Fable 5
- Claude Mythos 5.2, Claude Mythos 5.1 and Claude Mythos 5
- Claude Opus 5.6, Claude Opus 5.5 and Claude Opus 5
- Claude Sonnet 5.6 and Claude Sonnet 5.5
- Claude Haiku 5.5

Refusals are always on in the Messages API for these models. Other platforms, such as Amazon Bedrock, have their own model lists.